# Test plan: response handling for structured outputs on Claude Sonnet 5.6

**Scope.** A service turns product listings into JSON with structured outputs. It ran on Claude Sonnet 5.5 with thinking off and is moving to adaptive thinking on Claude Sonnet 5.6. These tests cover the schema that it sends and the code that reads each response.

**Test 1: leading thinking block.** Give the reader a response whose first block is a `thinking` block. It passes if it still finds the answer. Claude Sonnet 5.6 can begin a response this way, and a reader written for thinking-off requests can break without any API error to flag it.

**Test 2: token headroom.** Run the longest listings with the current `max_tokens` value (`maxTokens` in Java and PHP, `MaxTokens` in C# and Go). Thinking on Claude Sonnet 5.6 draws on that same limit.

**Test 3: empty progress updates.** For runs that call tools, confirm that the status display copes with blank progress updates between tool calls, which is the default on Claude Sonnet 5.6.

**Test 4: schema keywords.** Submit every production schema. Claude Sonnet 5.6 returns a 400 error for most keywords outside JSON Schema, `nullable` among them, in both structured outputs and strict tool use. Acceptance by Claude Sonnet 5.5 proves nothing here; remove or replace such keywords.

**Test 5: schema mismatch.** Mismatches are rare, so simulate a response with the stop reason `schema_enforcement_failed`. The service must look at the stop reason first, then skip JSON parsing and any strict tool call. Claude Sonnet 5.5 never returned this value.

**Test 6: Amazon Bedrock.** Simulate the mismatch as an error, which is how Bedrock reports it.